A night-shift supervisor hands production numbers to the day crew every morning. One day a figure in an export file is garbled and another lookup returns nothing. He wants to know whether an automated report would fill those gaps with something plausible.

According to its README, the Claude for Manufacturing plugin, kept in Anthropic's claude-plugins-official repository, follows a rule called "No invented numbers." The rule covers both of his cases. A figure that cannot be read is reported as unreadable and is never guessed. An empty result is reported as empty and never as zero. For the supervisor, the garbled figure would be marked unreadable and the blank lookup marked empty, so neither could be mistaken for a measured value.

The README describes the plugin as a reference implementation, not actively maintained or monitored, and provided AS IS without warranty.